`CLAUDE_CODE_EVEN_MORE_DANGEROUSLY_SKIP_PERMISSIONS` (v2.1.311 or later) has no effect while Claude Code hasn't successfully read your managed settings sources, so critical-path `rm` and `rmdir` commands keep their usual prompt or denial in `bypassPermissions` mode. Server-managed settings that keep failing to load and failed Windows registry queries have their own troubleshooting. For any other failure, ask whoever manages that settings source to fix it. The variable removes a safety prompt for destructive deletes, so set it only in an isolated environment whose contents you can afford to lose.